**Design note: who controls what when adopting Claude Code Review**

Claude Code Review is a managed service that reviews GitHub pull requests in repositories chosen by a Claude organization. Its behavior is set in several places, each handled by different people.

**Turning it on.** Setup belongs to Owners and Claude Ship admins. They enable Code Review and decide, for each repository, when reviews run and at what level of thoroughness. Timing modes include **Manual**, **Once after PR creation** and **After every push**. If your plan doesn't include Code Review, `/code-review` in a Claude Code session can still review a branch locally.

**Shaping the findings.** What Claude flags is customized with two files, `REVIEW.md` and `CLAUDE.md`. A developer who keeps seeing the same kind of finding can ask a maintainer to add a rule to `REVIEW.md`.

**Covering the gaps.** Automatic reviews skip draft pull requests and pull requests from forks. People with write, maintain, or admin permission cover those by posting a comment command such as `@claude review`, which starts a single review.

**Avoiding a trigger collision.** Before the team begins using that command, check whether the repository also runs the Claude Code GitHub Action in interactive mode. The Action's default trigger phrase is `@claude`, so with the default in place a comment of `@claude review` launches the Action as well as Code Review. Whoever maintains the workflow separates them with two changes. First, give the Action's `trigger_phrase` input a different phrase. Second, swap every `@claude` in the workflow's `if` condition for that phrase, so the Action starts on the new phrase instead.